Jonas freelances for small businesses and keeps his projects on GitLab. He has half an hour before a client call and wants to see Claude work in one of his pipelines with as little configuration as possible.

The quick setup for Claude Code in GitLab CI/CD, an integration currently in beta, is the fastest way to get started, and it has two steps. First, Jonas opens **Settings** → **CI/CD** → **Variables** and adds `ANTHROPIC_API_KEY` as a masked variable, marking it protected as needed. Second, he adds one Claude job to `.gitlab-ci.yml`.

This route uses the Claude API as the provider. Running on Amazon Bedrock or Google Cloud's Agent Platform requires that provider's own authentication and environment setup, and for production the manual setup is the recommended one.